**Q: Was Claude the only AI tool NBIM used?**

It wasn't. Norwegian Bank Investment Management (NBIM), manager of Norway's sovereign wealth fund, used complementary tools alongside Claude. Anthropic's financial services guide to building autonomous AI agents names two of them, each with its own purpose: Cursor for developers and Microsoft Copilot for Office tasks. Claude for Enterprise was the tool deployed to all 700 employees across laptops, phones and tablets, while Cursor and Microsoft Copilot formed further parts of what the guide describes as NBIM's multi-layered AI strategy.